Revoking a mystery certificate authority (CA) doesn't necessarily close the matter on a Claude Enterprise MCP tunnel. The listed CA could simply be an older one that an install continues to serve, and that possibility is tested first when you and an Owner follow "Revoke an unused certificate". Where the test produces no explanation, further action is needed whether or not the Owner has revoked the CA: follow the steps to respond to a compromised MCP tunnel as well.